**Triage for a rejected Claude Opus 5.6 call**

Status 400 appears in the logs for a call to `claude-opus-5-6`, and the on-call developer needs somewhere to begin. Three questions narrow the search. Does the request force the model to use a tool? Does it supply the beginning of the assistant's response? Does it set values that control sampling? These correspond to forced tool use, prefill, and sampling parameters, all of which can trigger a 400 on Claude Opus 5.6. Answering no to all three does not clear the request, since other settings may also cause the error.